**Q: I use a screen reader and wanted a quick sense of a whole deck in Claude Slides. I figured the view that shows all the slides together was the place, but it's silent. Am I missing a setting?**

That view is called "Canvas," and although it displays every slide at once, it doesn't give a screen reader anything to read. For an overview of a Claude Slides deck, use the list of slide thumbnails instead.

Press F6 until you reach the thumbnail list, then move between slides with the Left and Right arrow keys. Home and End take you to the first and last slide, and Return (Enter on Windows) moves you onto a slide in the editor.